**Q: I assumed Claude could only paste a plain text table into the chat, and that I'd have to look up the travel info myself first. Is that still right?**

No on both counts. The Claude app can search online for current travel information, and it can generate an actual spreadsheet file with conditional formatting, formulas and embedded images. It handles the research and the spreadsheet design simultaneously, so you don't need to gather the data before asking for the layout. Toggle Web Search on in the chat bar before you start. If you have the new Claude experience, there is no such toggle, and Claude searches the web when it helps.